Stopping Claude from discovering a hub-installed community skill as active, while leaving its files, references, templates and config in place, comes down to changing a filename. The skill's `SKILL.md` is given the name `SKILL.md.disabled`, and the rest of the skill's material remains on disk.

```
before: SKILL.md
after:  SKILL.md.disabled
```

This rename is how `/disable` works in legal-builder-hub, the plugin for finding and installing community legal skills in Anthropic's claude-for-legal repository on GitHub.